**There's a small icon above my MCP App in the Claude chat that I didn't code. What is it?**

It may be the expand button, an icon that Claude itself shows above an inline view. A view is one rendered instance of your MCP App's UI, and inline means that it appears in the conversation. A user clicks the expand button to open the view in the side panel next to the conversation, or full screen where the panel can't open. Claude leaves the button out when the view's `availableDisplayModes` list is empty or lacks `fullscreen`. If a view supports `fullscreen` and still has no expand button, the organization may not have access to the side panel.